**Why does a browser agent need so many safeguards if my prompts are harmless?**

*I'm the only one writing prompts for my agent, which uses the beta browser toolset in Anthropic's Python SDK. Where is the risk coming from?*

Your prompt isn't the only input. Claude's next action depends on the pages it reads, so web content can influence what the agent does. A page, or text that someone injected into a page, can attempt three kinds of harm: reaching internal services, pulling files off the host, and triggering actions that have real effects.

This holds for the browser toolset in both the Python and TypeScript SDKs. Put safeguards in place before you run your driver (the code that operates the browser) against anything other than a throwaway browser.